Managed Agents resources handled by the default block of the Anthropic Terraform provider, meaning the `provider "anthropic"` block with no alias, are placed in whichever Claude API workspace that block's credential acts in. The workspace has to exist already when you plan. If Terraform itself is meant to create the workspace, the Managed Agents resources belong in a second, separate configuration.